**Source-code mode of `prefix_diff.py`**

```text
python3 shared/preserved-thinking-migration/prefix_diff.py --scan path/to/repo
```

This command prints `file:line` leads grouped by cause for a preserved thinking migration on the Claude API (models such as Claude Fable 5.1 and Opus 5.5+). Causes include slicing of the messages array, tool lists mutated after session start, the opening message rebuilt from state, trimmed tool results, media caps and URL re-signing. Each lead is a regex match rather than a finding, so it needs confirming with the pair diff of consecutive requests or the API's response.